Priya handles payments for a translation agency's Claude Console organization under the `billing` role, and she is writing a small Python script that pulls organization details into a monthly report. She needs a credential for the Admin API, the interface for managing members, workspaces, invites, and API keys by code.

A Console Admin API key (starting with `sk-ant-admin...`) would serve, but creating one requires the admin organization role. The `billing` role covers the playground and billing details only, so a member with the `admin` role has to provision the key. It is sent in the `x-api-key` header or the `authorization: Bearer` header.

With the Anthropic Python SDK client authenticated by that key, this call to `/v1/organizations/me` returns the organization that the credential belongs to:

```python
client = anthropic.Anthropic()

organization = client.organization.retrieve()

print(f"id: {organization.id}")
print(f"name: {organization.name}")
```